Reindexing a large product catalog keeps a search engine busy for ten minutes. Its operations console, written in Rust, has Claude start the reindex, and operators want to go on checking cluster settings in the same chat.

Async tools on the Claude Messages API allow that. The console returns a running `tool_result` immediately and a second `tool_result` for the same call when reindexing ends. It also adds the wait tool, which Claude calls when it has nothing else to do or say until a result arrives. The Rust SDK writes it like this:

```rust
let client = anthropic::ClientBuilder::from_env().max_retries(10).build()?;

// wait tool
.add_tool(WaitTool20261101::new().max_wait_seconds(600))

// running result
call.result("...").status(ToolResultBlockParamStatus::Running)
```

One helper is off limits for any result that carries `status`: `error_result()` sets `is_error`, and a block can't have both fields. The 10 retries help the loop survive a short API overload during a reindex.